**Pre-launch checklist: a Python chat service on the Claude Messages API**

Go through these items before shipping a service that calls Claude with the Anthropic Python SDK.

**Message roles**

- The `messages` list opens with a `user` entry. This is required, so check it after any code that trims or rebuilds history.
- No validation step rejects two neighboring messages with the same role. The API accepts them and merges them into one turn.
- Any `role: "system"` message placed partway through the conversation is sent only to a model that supports it. Such a message needs no beta header, so none should have been added for it.

**Request parameters**

- The output limit is known. A common wrapper method, `ConversationManager.send(self, user_message: str, **kwargs) -> str`, builds its call as shown below, so `max_tokens` is 16000 when the caller supplies none.
- Extra keyword arguments given to `send` are valid for `client.messages.create`, since `**kwargs` hands them over.

```python
response = self.client.messages.create(
    model=self.model,
    max_tokens=kwargs.get("max_tokens", 16000),
    system=self.system,
    messages=self.messages,
    **kwargs
)
```

**Diagnostics**

- The request ID of each response is logged. The SDK populates `_request_id` from the `request-id` header on every response object, and Anthropic should be given that ID in a failure report.
- Responses are converted with the SDK's helpers: `to_dict()` where code wants a plain dict, and `to_json()` where it wants the Pydantic model serialized.

```python
print(response._request_id)
record = response.to_dict()
print(response.to_json())
```